Claude can be active in a Slack channel that an audit recorded as off. When the channel is shared across Enterprise Grid workspaces, turning Claude on for it under a different workspace can be the cause. An auditor using the Claude Tag API (a beta for Claude Enterprise organizations only) who read the channel under just one workspace has seen one `enabled` value, and should also consider the same channel under another workspace.